Stopping a bad push and reviewing code against a team's standards are handled by tools that attendees set up themselves in Anthropic's Claude Code training. A hook blocks the bad push, a subagent does the standards review, and attendees also run `/code-review`. Together these make up the "put checks in place" step of the Claude Code Level 1 workshop, matching its habit of letting subagents and hooks check the work.